**Q: Our Zoom Virtual Agent campaign is published and behaves well in the browser. How do I actually get it into our phone apps, and how does the app find out when someone exits or needs a support handoff?**

The Zoom plugin for Claude covers this in steps three and four of its "Virtual Agent Campaign Web and Mobile Wrapper" use case. First, embed the same campaign URL that the website uses in Android/iOS WebView containers, the app components that display web content. Next, inject bridge handlers, which connect the web content to the native app. The use case names three things for them to handle: exit, common commands and `support_handoff`. For platform detail it lists two references, "Android JS Bridge Patterns" and "iOS JS Bridge Patterns".